**In the pitch-deck skill's table XML, text columns are left-aligned and number columns centered. Have I got that right, and how is a cell put together?**

You have. The PowerPoint XML Reference in anthropics/financial-services uses `<a:pPr algn="l"/>` for text columns and `<a:pPr algn="ctr"/>` for numeric ones. A row is `<a:tr>`, with its height `h` in EMUs. Each cell is an `<a:tc>` holding an `<a:txBody>` and an `<a:tcPr>`. The text body contains `<a:bodyPr/>`, `<a:lstStyle/>` and `<a:p>` paragraphs, whose `<a:r>` runs carry `<a:rPr>` and `<a:t>`.

```xml
<a:tr h="370840">
  <a:tc>
    <a:txBody>
      <a:bodyPr/>
      <a:lstStyle/>
      <a:p>
        <a:pPr algn="ctr"/>
        <a:r>
          <a:rPr lang="en-US" sz="1000"/>
          <a:t>22.1</a:t>
        </a:r>
      </a:p>
    </a:txBody>
    <a:tcPr/>
  </a:tc>
</a:tr>
```

Use this to fine-tune cells after python-pptx has created the table.